While reviewing his spending in a chat with Claude, a plumber spots a hardware store purchase filed under groceries. He wonders whether the assistant can move it to the right place and raise his budget for supplies at the same time. Through the Copilot Money connector, it cannot. The connector, which links the Copilot Money personal finance app to Claude, is currently read-only. It can view a user's Copilot Money data, but it cannot change transactions, categories, or budgets. The tool list matches this limit: all 24 tool names begin with `get-`, such as `get-categories` and `get-accounts`. The plumber can keep using Claude to ask what he spent and how he is tracking against his budget, but the recategorization and the budget change will not happen through the connector.